**A cart that disappears seconds after it's made**

Nadia's online store runs three copies of its MCP (Model Context Protocol) server, and each copy keeps shopping carts in memory. Seconds after Claude creates a cart, the `add_item` tool sometimes reports that no cart matches the `cart_id`.

The `cart_id` is a handle, an ID that Claude sends back so the server can find a record. The trouble is where the record lives. When several copies of an MCP server run, the next tool call might go to a different copy, one that never held the cart in its memory. Memory has a second weakness: anything kept there is lost when the server restarts.

A hosted MCP server that uses handles should save what its tools create in one database that all copies share. Once Nadia moves the carts there, any copy can look up a `cart_id`.